**Finding out how long a balance lasts**

Yuki, a freelance illustrator on Claude Max, has prepaid for extra usage several times over the past months. She can't remember the dates and has begun digging through old receipts to work out when any of it lapses.

Her prepaid balance consists of usage credits, the pay-as-you-go option for Claude Pro, Max, and Ultra, and the dates are already recorded for her. Expiration dates are shown on the **Usage** page in Settings. Anthropic also emails her before her purchased credits expire.

The dates are worth checking because unused credits are removed from the balance at expiry. Credits purchased on or after December 7, 2026 generally expire 12 months after purchase, those purchased earlier don't expire, and dates may vary in certain countries.